**Q: Why "this session isn't eligible" in Claude Code auto mode? What's the usual culprit?**

Most often it's an LLM gateway or proxy sitting between Claude Code and the API. The notice appears when the server's auto mode checks, which vet actions such as shell commands and network requests before they run, aren't reaching your session, and Claude Code is making its own classifier requests instead.

Read the notice closely, because it names the gateway when Claude Code can identify one. You can press **Enter** to continue. If a gateway is the cause, having it pass the server's checks through keeps the notice from appearing in new sessions.